**Troubleshooting: matching a difficulty with AI to a Claude Academy course**

Each entry below describes a common difficulty and names the course at Claude Academy (academy.claude.com) that addresses it.

**Symptom: "I have no method for working with AI. I just try things."**
Take "AI Fluency: Framework and foundations". This course teaches collaboration with AI that is effective, efficient, ethical, and safe. Its method is the 4D framework, named for its four components: Delegation, Description, Discernment, and Diligence.

**Symptom: "I can't tell which tasks a language model can handle and which it can't."**
The gap here is in your mental model, and "AI capabilities and limitations" is the course that builds an accurate one. It explains what large language models can and cannot do by way of next-token prediction, knowledge, working memory, steerability, and context limits.

**Symptom: "Everyone on my team uses AI alone, and we want to start using it together."**
Look at "Building effective human-agent teams". It examines what is gained by moving from single-player to multiplayer AI, and it teaches how to prepare a team to make that shift. Be aware that this course is in beta.

**More than one symptom applies.**
The three courses address different needs, so they can be combined. A manager who lacks a working method and also wants the team to share its use of AI could learn the 4D framework in "AI Fluency: Framework and foundations" and also take the beta course on human-agent teams.